# A note to a new teammate: what the `bash` shell promises under Managed Agents async tools

You asked why our prompts repeat absolute paths in every command. Our Claude Managed Agents sessions run in a cloud environment and are created with `async_tools={"type": "enabled"}`, so the agent keeps working while tool calls run, and the scripts it starts (the things that make those calls) can be open side by side.

Each thread has one shell, and every script on that thread uses it. A `cd` or an exported variable from one call may still be in effect for the next call, even when another script makes it. The shell may also restart at any moment and lose both. Treat either outcome as possible. Because the shell is shared, a call can also have to wait until the running one ends.

This affects approvals. When a person allows a call, the confirmation covers the call's input and nothing else. Other calls can change files, the working directory and shell variables while the decision is pending, so `make clean` may run somewhere the approver didn't picture. The allowed call can also start while an earlier call still waits.

Don't use `&` to escape the time limit of about 5 minutes for `bash`. A background process doesn't keep the session `running`, and it can stop once the sandbox has received no calls for a few minutes. It can also survive a `user.interrupt`, which ends all scripts on the threads it reaches and makes the server close their open calls with error results.

Long work goes into a custom tool that our own code answers without `EnvironmentWorker` or the session tool runner. Such a call has no limit, whereas either helper gives a custom tool 325 seconds. An interrupt doesn't stop that code of ours either.